**Clearing: one result per refusal type**

**Clear attestation** affects the two comment-related refusals on the Security posture page in claude.ai differently. Where the organization cannot see the comment, clearing ends the refusal, but it deletes the hidden comment and ends an attestation still in effect. Where a comment could not be loaded, clearing might not end the message, which can remain on every attestation. Any comment on the cleared attestation is deleted in that case too, and neither deletion can be undone.